Shutdown signals are handled through task cancellation in a Python worker for self-hosted Claude Managed Agents (beta). Wrap the endless run in `asyncio.create_task`, register `task.cancel` for `SIGINT` and `SIGTERM`, and await the task while suppressing the cancellation error:

```python
task = asyncio.create_task(worker.run())
loop = asyncio.get_running_loop()
for signum in (signal.SIGINT, signal.SIGTERM):
    loop.add_signal_handler(signum, task.cancel)
with contextlib.suppress(asyncio.CancelledError):
    await task
```

To build `worker`, pull `ANTHROPIC_ENVIRONMENT_ID` and `ANTHROPIC_ENVIRONMENT_KEY` from `os.environ`. Give the key to `AsyncAnthropic(auth_token=environment_key)` and again as `environment_key=`, beside `environment_id=`, to the `EnvironmentWorker` class from `anthropic.lib.environments`.